**Claude Code self-hosted environments: network access and custom tooling**

A self-hosted environment runs Claude Code cloud sessions inside your organization's network. From there, sessions can reach internal services, databases, and registries, and none of those has to be exposed to the public internet. You also control the image used by runners, the programs on your hosts that execute sessions. Compilers, SDKs, and internal CLIs pre-installed in that image are present from the start, so every session begins ready to build. The feature is in public beta on Team and Enterprise plans and is off by default.